Samir, a chief of staff, has watched his colleagues settle into a few AI habits and then stop exploring. He wants a way to draw out fresh ideas from the people who do the work.

Airtree, a venture capital firm, had a plan for this. Asked by Anthropic where she saw the most untapped potential for Claude Cowork, the tool that lets Claude complete tasks autonomously with access to local files, Partner Jackie Vullinghs said: "We are just scratching the surface." She explained that Airtree had planned an internal hackathon where the team pitches Cowork workflows to build. The format suits a team that, by her account, self-organizes around building new workflows rather than waiting to be shown what is possible. At the time of the interview the event was planned, with ideas already coming in.